**Making sure a sign-out really happened**

Tomasz teaches evening coding classes and signs out of the Claude Code VS Code extension before handing a lab computer to the next instructor. One night he closes every Claude panel first, signs out, and sees an error. He is tempted to dismiss it and leave.

He should take it seriously. Version 2.1.335 (December 3, 2026) of the extension changed sign-out: with no Claude view open, a failed sign-out shows an error, and the user may stay signed in. Tomasz treats the account as possibly still active and confirms that he is signed out before walking away.

Some lab machines run Claude Code behind a process wrapper, a program that launches it on the extension's behalf. On those, the same release made the notice say where the sign-out ran, so he reads that line too.